**Q: Script keeps calling tools after the budget runs out. What does the server do?**

It refuses the new work in two steps. This applies to Claude Managed Agents (beta, header `managed-agents-2026-04-01`) when a session with async tools reaches the cap of its session budget.

From the cap onward, no new call runs. The first new call that a script attempts returns an error to that script. If the script then tries another call, the server ends the script, though only after the calls that it already has open have results.

Take a script with two lookups still open at the cap. Its third call gets an error. Should it attempt a fourth, the server lets the two lookups get their results and then ends the script.